Ingrid manages identity for a manufacturing company. One automated login to Anthropic has no setting for the token's intended recipient, and she worries that a token issued for some unrelated service would be accepted.

Leaving the field out does not remove the check. The field is `match.audience` on a federation rule, the rule binding an external OIDC identity to Anthropic, and the `anthropic_federation_rule` data source in the Anthropic Terraform provider (public beta) exposes it read-only. It is an exact match against the `aud` claim of the verified JWT (JSON Web Token); when `aud` is an array, any element can match. When `audience` is omitted, the JWT's `aud` must still equal Anthropic's expected audience for the issuer. Setting the field overrides that default.

```hcl
output "audience" {
  value = data.anthropic_federation_rule.factory.match.audience
}
```